**The page you approved against may be out of date**

Imagine a person taking a minute to approve a click while the webpage updates underneath. The call then runs on the updated page, since no fresh check of the page happens before execution. This is a limitation of the browser toolset, in beta in the Claude Python and TypeScript SDKs: every approval relies on the last state report, the report that comes from `_browser_state` (Python) or `browserState` (TypeScript).